Prefixes tell the identifiers apart in the example thread for Managed Agents on Amazon Bedrock (beta, Claude API). A value such as `sesn_011CZkZAtmR3yMPDzynEDxu7` is the session ID, `agent_011CZkYqphY8vELVzwCUpqiQ` is the agent ID, and `sthr_011CZkZVWa6oJjw1rgXZpnBt` is the thread ID. All three, with their `sesn_`, `agent_` and `sthr_` beginnings, come from the example response of the Get Session Thread (Amazon Bedrock) endpoint.